**Network limits when a model drives a browser**

Some requests escape a driver's interception, and anyone who can connect to an exposed DevTools port controls the browser completely, with no authentication and without passing the URL policy, the file policy or the `confirm` approval callback. Both gaps are closed at the network level when using the Anthropic Python SDK's browser toolset (`browser_toolset_20260801`, on `client.beta.messages`). Restrict DevTools access to the model loop's host, and give the browser's container egress rules whose allowed destinations are just the hosts required by the task.